**The Claude Approvals check on my fork PR seems stuck waiting for a "maintainer". Does that mean the project owner?**

Not necessarily. In Claude Approvals, a maintainer is simply someone with write access to the repository. Approvals adds a check named **Claude Approvals** to the pull requests it evaluates, and the check reports who still has to approve under the repository's policy file, `.claude/approvals.yml`. On a pull request from a fork, Approvals can wait for a maintainer before it moves forward. The maintainer may need to vouch for your commit so that classifiers such as Code Review can count, and may need to approve as well. Ask someone with write access, other than whoever opened the pull request, to take a look.